**Testing an EKS projected token by hand**

To confirm that Workload Identity Federation works for an EKS pod, trade its projected service-account token directly and inspect the response. Working inside the pod, load the file's contents into a shell variable, then send that JWT as the `assertion` along with the four federation IDs. The POST goes to the Claude API's `/v1/oauth/token` endpoint.

```bash
JWT=$(cat "$ANTHROPIC_IDENTITY_TOKEN_FILE")

curl -sS https://api.anthropic.com/v1/oauth/token \
  -H "content-type: application/json" \
  -d @- <<JSON
{"grant_type": "urn:ietf:params:oauth:grant-type:jwt-bearer",
 "assertion": "$JWT",
 "federation_rule_id": "$ANTHROPIC_FEDERATION_RULE_ID",
 "organization_id": "$ANTHROPIC_ORGANIZATION_ID",
 "service_account_id": "$ANTHROPIC_SERVICE_ACCOUNT_ID",
 "workspace_id": "$ANTHROPIC_WORKSPACE_ID"}
JSON
```